Whether an agent may write multi-agent programs and start runs of them is configured on the agent itself in Claude Managed Agents, a beta product. Switching that ability on, or switching it off again, means changing the dynamic workflows setting. A C# or Go developer finds it as `Workflows` within the agent's `Multiagent` block. Outside those two SDKs, the spelling is lowercase: `workflows` within `multiagent`.